**Timetables that change every week**

A ferry operator's travel assistant must give this week's sailing times, know the operator's own baggage rules, and show which notice each answer came from. Relying on what a language model memorized during training will not cover these needs.

Retrieval augmented generation (RAG) suits them. In RAG, relevant documents are fetched when the question arrives and passed to the model with it. The technique can be particularly useful for tasks that require up-to-date information, domain-specific knowledge, or explicit citation of sources, and the ferry assistant has all three.

Because the model gains access to information beyond its training data, it depends less on memorization, factual accuracy improves, and responses are better grounded in evidence. The developer should retrieve the current timetable and notices for each query and send them to Claude through the Claude API.